**Slack connector for Claude: full tool list**

The Slack connector, which links Claude to Slack, lists 11 tools on its Claude marketplace page. A tool here is a named action that the connector makes available to Claude. In the listing's order, they are:

- `slack_send_message`
- `slack_search_public_and_private`
- `slack_search_users`
- `slack_search_channels`
- `slack_search_public`
- `slack_read_channel`
- `slack_read_thread`
- `slack_create_canvas`
- `slack_update_canvas`
- `slack_read_canvas`
- `slack_read_user_profile`

Every name begins with the prefix `slack_`.